# Pre-launch checklist: reinserting recent turns under threshold compaction (Claude API)

Use this list if your application relies on compaction at a token threshold, a beta feature of the Claude API, and wants its latest turns to reach Claude unchanged. In this mode, a single parameter on ordinary requests sets a trigger, and the API summarizes older turns when input tokens get to that trigger.

- [ ] **Responses are appended normally.** The application doesn't trim the history itself. Content ahead of the compaction block, which holds the summary, is dropped by the API.
- [ ] **Recent turns are put back deliberately.** Keeping them verbatim in this mode takes two steps: pause after compaction, then reinsert the turns.
- [ ] **Thinking in the reinserted turns is handled.** On models with preserved thinking, reinserted turns lose their thinking under threshold compaction. Either strip the thinking from those turns in your own code, or have the API drop it with this setting:

```
prefix_mismatch_behavior: "drop_block"
```

- [ ] **The mode still matches the requirement.** Threshold compaction suits a team that wants the API to look after context within ordinary requests. If the product must keep recent turns *and* their thinking, needs to pick the moment of compaction, or can't wait while a summary is written, compaction on demand (also beta) is the mode to choose.

For comparison, compaction on demand can also leave the last few turns word for word. Its summary then covers only the older turns.